Position is the wrong way to find the answer in a Claude Haiku 5.5 response. Messages API code that takes the first content block as the reply should select blocks by `type` after migrating. The request side has a related edit. Where a Claude Haiku 4.5 request enabled thinking with a token budget, as in this field, Claude Haiku 5.5 answers with a 400 error:

```json
"thinking": { "type": "enabled", "budget_tokens": 8000 }
```

The working replacement is adaptive thinking:

```json
"thinking": { "type": "adaptive" }
```